**Layering command-line settings over an MCP Inspector file**

To load servers from a `--catalog` or `--config` file and still set HTTP headers or the protocol era from the command line, run the CLI or TUI client of the MCP (Model Context Protocol) Inspector. Both place those values on top of what the file specifies. The web client, which is the default, is stricter in this respect and refuses the combination. The two flags affected are `--header` and `--protocol-era`.